A developer maintains a data-collection program that runs on small computers installed at warehouses in several towns. She has a new version to roll out, and one site has been misbehaving since last week.

Both jobs fall within what the IronFlock connector offers Claude users. Its marketplace listing says users can deploy, update and manage applications across distributed edge devices, meaning hardware spread over many locations close to the equipment. That addresses the rollout. The listing also says users can monitor device health, troubleshoot applications and analyze system logs, which addresses the troubled site.

After adding the connector to Claude with an IronFlock account and API key, she can ask about the health of the problem device, go through its logs, and then update the application across her devices. What she can reach depends on her scoped API key and existing IronFlock user permissions.